**Working with a single service account in a workspace**

When code needs to read, change or take out one service account in a workspace, the Anthropic TypeScript SDK expects the service account ID in the first position, even though the workspace ID comes earlier in the path /v1/organizations/workspaces/{workspace_id}/service_accounts/{service_account_id}. Reading is a GET through `retrieve`, changing is a POST through `update`, and taking out is a DELETE through `remove`, all on `client.organization.workspaces.serviceAccounts`.

```ts
client.organization.workspaces.serviceAccounts.retrieve(serviceAccountID, { ...params }) // -> ServiceAccountWorkspaceMember
client.organization.workspaces.serviceAccounts.update(serviceAccountID, { ...params })   // -> ServiceAccountWorkspaceMember
client.organization.workspaces.serviceAccounts.remove(serviceAccountID, { ...params })   // -> ServiceAccountRemoveResponse
```